**Comparison: Routine Work Without and With Claude Cowork, as Anthropic Describes It**

Anthropic's Claude Cowork product guide contrasts two versions of a knowledge worker's week. Claude Cowork is the Claude product that carries out tasks a user assigns to it, working from the user's folders and connected apps. The figures below are the guide's own illustrations of its argument that context gathering, meaning the search for the files and conversations a job depends on, consumes much of the day.

| Routine job | Done by hand, in the guide's illustration | With Claude Cowork, according to the guide |
|---|---|---|
| Weekly update | Ninety minutes in total, eighty of them spent finding things | Friday updates happen in the background |
| Meeting prep | Opening the invite, the last three docs the attendees touched and the project's Slack channel | Meeting prep happens in the background |
| Catching up | A half-day project after a day off | Monday catch-ups happen in the background |

Inbox triage also appears on the guide's list of jobs that move to the background. What these four jobs have in common, in Anthropic's description, is that they recur and that none of them ever justified a tool of its own. Of the manual gathering, the guide says that it is not the work a person was hired to do, even though it is where the day goes.

For a new user who wants to make this comparison firsthand, the guide's suggestion is modest in scale: "Start with one real task this week. Hand it to Claude Cowork and see what comes back." It adds that the habits it teaches compound from that starting point.